Seeing where uploaded material goes is possible once Claude has read a privacy policy in a chat at claude.ai. The request belongs in the same chat, since it points back to the policy already provided. A suitable prompt is "Make me a diagram of what happens to something I upload, according to this document." That wording comes from the Claude Academy course AI Fluency for Scientists, which is in beta.